**Steps and pre-checks for requiring customer tokens in the Console?**

*Change window is tonight. We want Linked billing to accept only customers' own tokens. What do I click, and what do I verify first?*

In the Claude Console, open your app's **Client authentication** tab. Under the operator service account, turn on **Disable operator-only tokenless authentication**, then confirm in the dialog box.

The Console's validation is narrow. It looks for three things on the app: `billing:attribution`, `offline_access`, and a default workspace. Two checks are left to you, and both come before the switch:

* Your secret store has a refresh token for each linked customer.
* Requests sent with those customers' access tokens succeed.

Linked billing belongs to Claude Platform OAuth, a Beta Service, so endpoints, parameters, and behavior can change.